**Running the check with AWS credentials**

Fatima is a cloud engineer whose company uses Claude Platform on AWS. A friend sent her a curl command for checking whether a telemetry destination responds, but it points at `api.anthropic.com` with an API key, and her environment holds AWS credentials.

On Claude Platform on AWS, the beta Test a Telemetry Destination endpoint is called on a regional host with a SigV4-signed request, SigV4 being AWS's request-signing scheme:

```bash
curl https://aws-external-anthropic.$AWS_REGION.api.aws/v1/organizations/telemetry_destinations/$DESTINATION_ID/test \
    -X POST \
    -H 'anthropic-version: 2026-10-21' \
    --aws-sigv4 "aws:amz:$AWS_REGION:aws-external-anthropic" \
    --user "$AWS_ACCESS_KEY_ID:$AWS_SECRET_ACCESS_KEY" \
    -H "x-amz-security-token: $AWS_SESSION_TOKEN" \
    -H "anthropic-workspace-id: $ANTHROPIC_AWS_WORKSPACE_ID"
```

The region appears in both the host name and the signing string. Her access key and secret go in `--user`, the session token in `x-amz-security-token`, and the workspace ID in `anthropic-workspace-id`. `DESTINATION_ID` starts with `tdst_`. Fatima judges the outcome by `result.type`, as HTTP 200 accompanies both `success` and `failure`.